**Q: I turned on a few skills in the claude.ai web app. Can I use those same skills when I run Claude Code in my terminal?**

Yes, provided the terminal session uses the same account. Skills and plugins that you have enabled on your claude.ai account sync to Claude Code sessions in the terminal, meaning the command-line interface (CLI). The condition is the sign-in: the Claude Code session must be signed in with the account on which you enabled them. Anthropic announced the feature in the claude.com changelog entry titled "Your claude.ai skills and plugins come with you to Claude Code." The sync covers both kinds of item, so plugins you've enabled on claude.ai come across as well as skills.